The release bot for a mobile game starts a security scan and is supposed to ship the build after the scan passes. Its developer assumes the order is guaranteed, because the scan was requested first.

Order of requests guarantees nothing when the scan is an async tool on the Claude Messages API. The application answers the scan call immediately with a `tool_result` whose `status` is `"running"`, and Claude keeps working, which includes calling other tools. It can therefore call the deploy tool before the scan has passed. The same holds for a refund or a payment that waits on an approval. The fix belongs in the deploy function: it looks at the application's own record of the scan and refuses the call until that record shows a pass, regardless of what Claude believes about the scan at that moment.